**Q: We already signed Anthropic's Commercial Terms, so I assume Linked billing adds no new paperwork. Correct?**

No, there is one more document to accept. When you create the OAuth app for Linked billing in the Claude Console, you select a checkbox that begins **I accept Linked Billing Terms on behalf of** your organization. That checkbox refers to the Linked Billing Beta Terms, published at anthropic.com/legal/linked-billing-terms.

Your existing contract still applies to the OAuth layer. Claude Platform OAuth, the Beta Service that Linked billing apps use, is provided under your agreement with Anthropic, such as the Commercial Terms of Service, and under the Service Specific Terms. It is prerelease software, so its endpoints, parameters, and behavior can change during the beta.